**Which Claude Tag API calls need a `settings` object?**

Both update calls do. In the Claude Tag API (beta, Claude Enterprise only), Update Slack Channel and Update Slack Workspace require a `settings` object. Set Up Slack Channel accepts one but doesn't require it, so you can set a channel up with or without settings. In the C# and Go SDKs the object is named `Settings`.

Requiring the object doesn't mean filling it completely, because each setting inside is optional. This is enough to change only the default model in an update:

```json
{"settings": {"model": "opus"}}
```